Members of a working group have sketched an idea for extending the Model Context Protocol (MCP). They want somewhere to publish and iterate on it, and one member has started drafting a formal proposal because he assumes that comes first.

SEP-3392 (created 2026-09-25) offers two ways into the Experimental stage, the first stage of the MCP extension lifecycle:

1. An Extension Maintainer, meaning a maintainer listed in the repository's `MAINTAINERS.md`, adds the extension to an `ext-<area>` repository at `specification/experimental/<name>`.
2. Any Maintainer creates an `experimental-ext-` repository for it.

The Extensions Track SEP is the entry requirement for Beta, so the group needs it when they want to advance. Anyone trying the idea meanwhile should know that an Experimental design may change or disappear without notice.